A library digitization project started with a short guide teaching Claude to read scanned PDFs. Now the developer has written advanced material and form-filling steps that most requests never touch.

An Agent Skill can bundle such content as extra files that Claude loads only when needed. The main file, `SKILL.md`, names each one by relative path and says when to read it. Anthropic's PDF example puts this in `pdf/SKILL.md`:

```markdown
For advanced features, JavaScript libraries, and detailed examples,
see ./reference.md. If you need to fill out a PDF form, read
./forms.md and follow its instructions.
```

Here `./reference.md` means `pdf/reference.md`, which holds advanced features, detailed examples and additional libraries that the main instructions leave out. Likewise `./forms.md` means `pdf/forms.md`, to be read when a PDF form has to be filled out. A plain text-extraction request needs neither file.